At a small design agency, the operations lead has two streams of spending to record: supplier bills in an inbox, and a feed of team card purchases from Ramp. She is tempted to run them into one list of things owed.

Doing so is a listed mistake in the ap-processor skill of Anthropic's Small Business plugin. A Ramp or Expensify charge is already paid, so it must not be staged as a payable, meaning a bill still waiting for payment. Staging it creates a liability that does not exist and sets up a genuine double payment. The skill's bad example is exactly a card feed and a bill inbox processed into the same payables list.

What the skill tells Claude to do is code the card charges without staging them for payment, keep them in a separate bucket, and state in the summary that it has done so.